**Q: I'm new to Zoom development and have my app's client ID and client secret. Where do I put them so the `@zoom/rtms` SDK example works, and what do I call them?**

Put them in a `.env` file as two environment variables. The SDK Quickstart in the RTMS skill of the partner-built Zoom plugin for Claude uses `ZM_RTMS_CLIENT` for the client ID and `ZM_RTMS_SECRET` for the client secret:

```bash
# .env
ZM_RTMS_CLIENT=your_client_id
ZM_RTMS_SECRET=your_client_secret
```

Replace the two placeholder values with your app's real credentials. Note the exact names: both start with `ZM_RTMS_`, the ID variable ends in `CLIENT`, and the secret variable ends in `SECRET`.